# External Storage and Its Display Name in the Claude API

External Storage is a storage bucket that lives in an organization's own cloud account. Anthropic writes inference data to that bucket from each Workspace the External Storage is attached to. In the Claude API, the resource is represented by the `BetaExternalStorage` object and is managed through beta organization endpoints.

One of those endpoints, Update External Storage, handles the resource's name:

```
POST /v1/organizations/external_storage/{external_storage_id}
```

It does one of two things: it gives the External Storage a new name, or it clears the name. The operation is available in any status. Storage whose status is still `pending_configuration` can be renamed, or have its name removed, without waiting for that status to change.

The path parameter `external_storage_id` selects the storage to update. It is the External Storage ID, a string that begins with `estrg_`, such as `estrg_01SDCCSbTxrXDpWc1phhtcfK`. One exception applies. When the request goes through Claude Platform on AWS and the storage's `provider_config.type` is `aws`, the bucket ARN serves as the ID in place of an `estrg_` value.

A successful call returns a `BetaExternalStorage` object. An example 200 response includes these fields:

- `id`, the identifier of the storage
- `type`, with the value `"external_storage"`
- `display_name`
- `status`, an object such as `{"type": "pending_configuration"}`
- `provider_config`
- `setup_template_version`
- `user_profile_id`
- `created_at` and `updated_at`